**Troubleshooting: a Claude API speedup that vanished the next morning**

*Symptom.* On Tuesday night a developer turned on streaming in a Claude API support bot, timed some replies, and found them faster than the figure recorded the previous Friday afternoon. On Wednesday morning the improvement was gone.

*Cause.* Tuesday's timing was set against an earlier number. Latency, the time a user waits for a task to finish, moves with traffic load and time of day, so two measurements taken days apart can differ even when the code is identical. The comparison said nothing about streaming.

*Fix.* The ground rules of `/claude-api latency-optimize`, the latency workflow in the claude-api skill, describe the valid procedure:

1. Put the setting being tested in a test runner or behind a flag. It is only being measured, and the edit stays a proposal until the measurement exists.
2. In a single run, time the current setup and the changed setup side by side, using the same tasks and the same client.
3. Run the project's eval, the test set that scores answer quality. A win needs two pieces of evidence on this workload: the eval shows that quality held, and the timing shows that the wait fell. Streaming gets no exemption, and neither do caching or limits, because every workload differs.

*If the paired timings are close.* When the gap between the two setups is inside the measurement noise, the result to report is "can't tell". When the work finds nothing worth adopting, the result is "no changes recommended". The workflow treats both as legitimate findings.